A transaction coordinator gets a call: the buyers need two more weeks, and both sides have agreed to close later. The offer is already in TurboOffice, and she needs its terms to reflect the new date.

The contract skill in the Turbooffice plugin for Claude covers this case. It handles an offer that already exists, whether it came from the user's side or from the other party, and everything done to that offer afterward. A change to the terms is included whatever the request calls it. The plugin's marketplace listing gives the example "move closing on the Brooks contract to Aug 19", and the coordinator can word her own request the same way. Some steps wait for her approval: sending paper for signatures, voiding paper that is out for signatures, ending an offer and recording a contract.